A teaching assistant grades a program that runs but no longer does what the student planned. He cannot tell whether the change was deliberate, and he does not want his question to sound like an accusation. The Intent-Diff Review in Maieutic deals with this. Maieutic is the student IDE that Paula Vásquez-Henríquez built for Anthropic's Built with Opus 4.7 Claude Code hackathon, and the review is the core of the tool.

Students in Maieutic write a plain-language spec before any code, so there is a stated intent to check against. In the review, Claude compares the spec against the final code and classifies each divergence as drift, revision or bug. It then surfaces a neutral, non-accusatory question that prompts the student to explain the issue themselves.